**Where is `pending_permission_requests`? It's not in the `SDKControlInitializeResponse` type.**

It sits one level up. In the Claude Code control protocol that the TypeScript Agent SDK uses, the control-response wrapper for a successful `initialize` carries the `pending_permission_requests` array, while `SDKControlInitializeResponse` describes only the payload inside that wrapper.

The array lists the permission requests that this Claude Code process has issued and that remain unresolved. Every entry is a full `control_request` message, in the same shape the session streams for permission requests while it runs:

```typescript
{ type: "control_request", request_id, request }
```

The array is guaranteed to be present from Claude Code v2.1.268; earlier versions could omit it.